Wei inherited a configuration file saved in GBK, and he expects to ask Claude Code for dozens of changes to it over the coming weeks. Each attempt with the Edit tool ends in `File is not valid UTF-8`, and nothing in his project depends on the old encoding.

Since he wants to keep using the Edit tool, he should convert the file to UTF-8 and then ask Claude to make the edit again. Claude Code's editing tools won't do that conversion on their own. Had the file been meant as UTF-8 all along, the equivalent step would be fixing its invalid bytes before asking for the edit again.

If Wei decides the old content isn't worth keeping and wants the whole file replaced with new UTF-8 text, the order matters: the file has to be deleted first, and then Claude creates it with the Write tool.